**Q: My manager wants to know what the optimization itself costs. If we let the Claude API skill search for a cheaper setup, what have those searches run to?**

Anthropic has figures for two `hillclimb` searches on the 114-task tau2-bench retail benchmark. The first, which went from Claude Opus 5 to Claude Sonnet 5 at `low` effort, cost $179 USD in evaluation runs and another $228 USD in the search's own tokens. It cut the agent's token cost from about $1,350 USD to $470 USD at 10,000 conversations a month. The second started from Claude Sonnet 5 at the default effort, took about 19 evaluation runs and $120 USD, and kept no change.